A developer at a publishing house is writing a helper script that clears a Plugin's installation setting, and he is unsure what to put in the two slots of the URL. Sometimes the script must act on the whole company and sometimes on the editors' group alone.

He is calling Remove Plugin Installation Setting in the Claude Enterprise Plugins API, `DELETE /v1/organizations/plugins/{plugin_id}/installation_settings/{target}`. The `plugin_id` path parameter takes the Plugin's ID, which starts with `plugin_`. The `target` path parameter takes one of two kinds of value: the literal word `organization` for the Plugin's organization-wide setting, or the ID of an RBAC Group, starting with `rbac_group_`, for that group's own setting.

The company-wide call therefore looks like this:

```
DELETE /v1/organizations/plugins/plugin_01JyHfbRkZvD1gW7oTqXc3Ne/installation_settings/organization
```

For the editors, he swaps `organization` for their `rbac_group_` ID.